**MCP parameter rules that Claude Code skips**

A parameter rule for an MCP tool must name exactly one tool and a parameter. While loading a settings file, Claude Code skips a rule for a whole server, a rule for a tool pattern, and any MCP allow rule with parentheses. A skipped rule is listed in the invalid-settings dialog when an interactive session starts, and in the output of `claude doctor`. Valid parameter rules for MCP tools in settings files require v2.1.352 or later.

```
mcp__github(repo:x)       skipped: whole server
mcp__github__*(repo:x)    skipped: tool pattern
```